**Q: Is Claude's web fetch tool eligible for Zero Data Retention in every version?**

Not by default. The web fetch tool is eligible for Zero Data Retention (ZDR), with restrictions that apply to Covered Models. However, `web_fetch_20260209` and later versions are not eligible for Legacy ZDR or EFS ZDR by default. The reason is that they use dynamic filtering, in which Claude writes and runs code to filter fetched content before it reaches the context window. You can turn dynamic filtering off by setting `"allowed_callers": ["direct"]` on the tool definition in your Messages API request:

```json
{
  "type": "web_fetch_20260318",
  "name": "web_fetch",
  "allowed_callers": ["direct"]
}
```